An engineering director learns that one of her staff, a maintainer in the Model Context Protocol (MCP) project, is leaving for another company. She assumes the position stays with her firm and starts picking a replacement.

MCP does not work that way. Membership in its maintainer groups is granted to individuals on merit, after they have shown expertise and alignment with MCP's direction. It is tied to the person and not to their employer, and no seats are reserved for specific companies. The departing engineer keeps the role at the new job.

Membership also has no term limit, so it does not lapse after a set period. Anyone else on the director's team who wants such a role has to earn it personally by demonstrating expertise and alignment with the project's direction.